**Must I hand-write the first batch of agent notes myself?**

*I just added a notes folder for Claude Fable 5 and it's empty. Months of earlier work with the model exist, but distilling it manually sounds painful.*

The model can do the distilling. Prompt Claude Fable 5 to look back over your previous sessions, have subagents (helper agents it delegates to) pull out the core themes and lessons, and save them to a location you name. Finish by telling it to consult that location in the future. Replace `[X]` with your notes folder:

```text
Reflect on the previous sessions we've had together. Use subagents to identify core themes and lessons, and store them in [X]. Make sure you know to reference [X] for future use.
```